An early-stage or specialized Model Context Protocol (MCP) SDK that is still exploring the protocol space falls under Tier 3, labeled "Experimental". One with an established implementation and active work toward full protocol support is Tier 2, "commitment to be fully supported". A well supported SDK that implements the whole protocol belongs in Tier 1, "fully supported". All three labels come from SEP-1730, the SDK tiering proposal created on 2025-10-29, which is kept as a historical record and does not reflect later protocol changes.